Before a hackathon, Kofi needs to tell sixty developers which ways of using Anthropic's coding tool are open to them, and he would rather query once than click through admin screens. The Compliance API call `GET /v1/compliance/organizations/{organization_id}/settings` lists Claude Code availability as booleans:

- `claude_code_desktop_enabled` ("Desktop", for Claude Code): members can use Claude Code in the Claude desktop app.
- `claude_code_web_enabled` ("Cloud sessions"): members can use Claude Code in cloud sessions.
- `claude_code_fast_mode_enabled` ("Fast mode"): members can use fast mode in Claude Code.
- `claude_code_workflows_enabled` ("Dynamic workflows"): members can run dynamic workflows in Claude Code.
- `claude_code_security_enabled` ("Turn on for your organization", for Claude Security): Claude Security is on.

These values are the enforced state after all policies are applied, which may differ from what is configured in the admin console. A developer's role may still limit them, because role limits are not reflected.